Zoom AI Services Scribe has two `GET` endpoints that read a single batch job, both taking `jobId` as a path parameter. The Zoom plugin's Scribe API reference in Anthropic's knowledge-work-plugins repository describes them this way:

```
GET /aiservices/scribe/jobs/{jobId}
  Response keys: job_id, state, submitted_at, summary

GET /aiservices/scribe/jobs/{jobId}/files
  Query params:  page_size, next_page_token
  Response keys: files, next_page_token
```

The first returns the job's status, and the second lists the job's files.